A research librarian's agent already searches and reads documents, and Wei, the developer supporting her, wants it to post findings to Slack too. He has written `send_slack_message` and would rather file it with the existing document tools than create a new group.

In Anthropic's agent-sdk-workshop (Agent SDK, Python), adding a tool to an existing category takes two edits in `02-breakouts/_shared/tool_library.py`. Wei adds the function to that category's server, then adds its full name to the category's list in `TOOL_CATALOG`:

```python
knowledge_server = create_sdk_mcp_server(
    name="knowledge", version="1.0.0",
    tools=[search_knowledge_base, read_document, send_slack_message],
)

TOOL_CATALOG = {
    "knowledge": (
        knowledge_server,
        [
            "mcp__knowledge__search_knowledge_base",
            "mcp__knowledge__read_document",
            "mcp__knowledge__send_slack_message",
        ],
    ),
    # other categories stay as they are
}
```

Registration consists of both edits. The server takes the function object, while the catalog takes a string that carries the `knowledge` category in the middle.